Drivers, planners and depot managers at a city bus operator change posts often. The IT lead wants a recurring check that the Claude Enterprise teams with powerful permissions contain only the people the company directory says belong there.

The Admin API's group endpoints support this audit:

1. List the groups and record each one's `id`, `name`, and `role_ids`. The `role_ids` show which groups carry sensitive roles.
2. For each of those groups, page through `GET /v1/organizations/rbac_groups/{rbac_group_id}/members` and compare the member emails with the identity provider's roster.
3. Remove anyone who no longer belongs with `DELETE /v1/organizations/rbac_groups/{rbac_group_id}/members/{user_id}`.

Groups whose `source_type` is `scim` are the exception in step 3: the identity provider owns their membership, so the change is made there. The Enterprise Admin API key needs `read:rbac_groups` for the reads and `write:rbac_groups` for the removals.